**What should the text around our link button say so customers don't connect the wrong accounts?**

Cover three points before real customers use Linked billing, the beta Claude Platform OAuth feature that bills Claude API requests to a customer's organization.

First, say who can approve: a person with the Admin or Billing role in their Claude organization. Second, show beside the button which account in your product is being linked. Third, ask the approver to check the Claude account that the approval page displays before accepting.

You can't verify the Claude side from the token response, because the code exchange doesn't say which organization the customer linked.